Someone can charge unrelated work to a cost code in Claude Enterprise without Claude flagging it, since each person picks the project or code themselves and nothing verifies the match. A code on the organization's list is likewise never compared with its finance systems; the list only narrows the choices users see. Spend reported through project tags and chat tags therefore reflects what users selected.